Reviewing a nonprofit's Claude Enterprise setup, operations director Amara has two questions that a list of settings doesn't answer: how much members actually use Claude, and what the roles her team created let people do.

Both appear in the security center, the page under "Security posture" in Organization settings that compares settings with Anthropic's recommended configuration. Adoption and activity figures describe how members use Claude, and they are displayed beside the controls, so Amara can read usage next to the configuration. The roles and connectors information shows what each custom role allows across connectors and Claude features.

A limit applies when she interprets the roles: custom roles take effect only for members whose role type is Custom. What a custom role allows therefore says nothing about a member with a different role type.